brief-section-drafter is one of the items included in Litigation Legal, a plugin in the Claude marketplace. It drafts a section of a brief in house style and keeps the draft consistent with the case theory. The listing sums up its standard as "every fact cited, every case checked, every argument tied to the theory." It is meant for requests such as "draft the [section]".